Turning off **Let Claude access this project from elsewhere** yourself is what keeps Claude Duet's **Access all my projects** switch from opening a project to your other projects in Claude Code Projects (public beta). The setting is in the project's **Project settings > General**. When it already displays as off, turn it on and then off again. After that, Claude Duet loses access to the project as well. Access between projects is a Pro, Max, and Ultra plan feature.